**What an attacker on the gateway host would control**

Whoever controls the machine running the gateway holds the upstream credential and the channel that delivers managed settings to all connected Claude Code developers, a reach similar to running the organization's device management (MDM). Settings capable of running shell commands go through an approval dialog in the CLI, so silent changes are limited, but the host still has to be protected. Claude apps gateway's design doesn't defend against this threat; securing the host falls to the operator.